The same builder chain is pasted in five places across a custom-furniture shop's Rust service: once for customers' messages, and again wherever the service approves an action or returns a lumber quote to its agent. The developer wants it written once.

For a Claude Managed Agents (beta) session, all of these are values of one type, `BetaManagedAgentsEventParams`, so a small closure covers them. It and `EventSendParams` come from `anthropic::types::beta::sessions::events`.

```rust
use anthropic::types::beta::sessions::events::{BetaManagedAgentsEventParams, EventSendParams};

let events = client.beta().sessions().events();
let send = |event: BetaManagedAgentsEventParams| {
    events.send(EventSendParams::builder().session_id(&session.id).events([event]).build())
};

let mut stream = events.stream(&session.id).await?;
send(BetaManagedAgentsEventParams::user_message("Quote an oak dining table")).await?;
```

Await each use with `.await?`. The closure accepts `user_tool_confirmation` and `user_custom_tool_result` events in the same way. Methods under `client.beta()` add their beta header themselves. The stream is opened before the first send because it delivers only later events.